**We're auditing how our services make outbound calls. What carries the traffic when Ruby code calls Claude, and are connections pooled?**

The Anthropic Ruby SDK (the `anthropic` gem, for Ruby 3.2.0 or higher) uses `net/http` as its HTTP transport. That library is part of Ruby's standard library, and it is what sends each request to the Claude API.

Connections are pooled, and the pooling is handled by the `connection_pool` gem. For your audit, record two components: `net/http` from the standard library for sending requests, and `connection_pool` for managing the pool of connections.